The Claude Console is where a customer-managed encryption keys (CMEK) key gets added to an organization and attached to a workspace on Claude Platform on AWS. You reach it by signing in through AWS. The console is not the only route for these two steps: both adding and attaching can be scripted instead, using the endpoints that the IAM actions documentation lists.